**Worked example: matching a debugging task to Honeybadger's tools**

Suppose a developer is chasing a production error and has added the Honeybadger plugin from the Claude marketplace. According to its listing, the plugin is Honeybadger's official MCP server, meant to supply an AI assistant with the production context needed to debug issues. It is offered for investigating production errors, querying logs, and managing dashboards and alarms.

**1. Investigate.** The developer asks the assistant to search errors, inspect the stack trace, and identify the affected users, all of which are described capabilities. The developer also has it query logs and events with BadgerQL.

**2. Retrieve records.** The listed retrieval tools include names for faults and deploys (`get_fault`, `get_fault_counts`, `get_fault_comment`, `get_deploy`) and for monitoring objects (`get_alarm`, `get_alarm_history`, `get_check_in`, `get_dashboard`).

**3. Record and monitor.** Because the server also manages dashboards, alarms, and check-ins, the developer can turn to creation tools. The names that fit this step are `create_fault_comment`, `create_alarm`, `create_dashboard` and `create_check_in`.

**4. Clean up.** If one of those objects is no longer wanted, a matching delete tool exists for it: `delete_fault_comment`, `delete_alarm`, `delete_dashboard` and `delete_check_in`.

Four other listed creation tools play no part in this example: `create_project`, `create_site`, `create_integration` and `create_ingestion_key`. They are paired in the same way, with `delete_project`, `delete_site`, `delete_integration` and `delete_ingestion_key`.